A plugin for an architecture drafting program explains building-plan annotations with Claude. The host program hands every plugin a ready-made way of making web requests, and the plugin's Java developer would like to use that and leave OkHttp out of the download entirely.

The Anthropic Java SDK allows a completely custom HTTP client, because its logic lives in `anthropic-java-core`, an artifact that does not depend on OkHttp and works with any HTTP client. The change takes three steps:

1. Replace the `anthropic-java` dependency with `anthropic-java-core`.
2. Write a class that implements the SDK's `HttpClient` interface. Here it would forward each request to the host program.
3. Construct `AnthropicClientImpl`, or `AnthropicClientAsyncImpl` for asynchronous calls, using the new class.

`AnthropicOkHttpClient` is not part of this setup, since it comes from the `anthropic-java-client-okhttp` artifact.